**Q: What stops a customer from typing someone else's order ID into a ticket and having the support agent fetch it?**

Your application stops it. In Anthropic's support-agent example for Claude Managed Agents (beta), the only route to the order API is this custom tool, shown in Python:

```python
{
    "type": "custom",
    "name": "lookup_order",
    "description": "Look up one order by its ID. Returns the status, the items, and the delivery date.",
    "input_schema": {
        "type": "object",
        "properties": {
            "order_id": {
                "type": "string",
                "description": "The order ID from the ticket",
            },
        },
        "required": ["order_id"],
    },
}
```

The application runs the tool, holds the order API key and checks each call, including that the order belongs to the ticket's sender. The tool stays on `always_allow`, the default permission policy for custom tools. That is acceptable here because `lookup_order` only reads and the application checks its calls.